**Q: I'm writing a parser for the Claude API's organization rate limit data. I assumed each `OrganizationRateLimitValue` has a numeric code for the kind of limit and the limit itself as a string. Did I get that right?**

You have the two types swapped. In the Claude API's organization Rate Limits reference, an `OrganizationRateLimitValue` object has two fields:

- `type` is a string. It names the limiter type, meaning which kind of limit the entry describes, for example `requests_per_minute`.
- `value` is a number. It holds the configured limit value for that limiter type.

Your parser should therefore read `type` as text and `value` as a number, and interpret each `value` according to the `type` that sits beside it in the same object.